**Q: I own the AWS account with Bedrock. What trust policy lets the Claude apps gateway assume my role, and does the gateway's role need Bedrock rights too?**

The trust policy names the gateway's own principal, such as its IRSA or ECS task role, and allows `sts:AssumeRole`:

```json
{
  "Version": "2012-10-17",
  "Statement": [{
    "Effect": "Allow",
    "Principal": { "AWS": "arn:aws:iam::111111111111:role/claude-gateway" },
    "Action": "sts:AssumeRole",
    "Condition": { "StringEquals": { "sts:ExternalId": "your-external-id" } }
  }]
}
```

Drop the `Condition` if the upstream's `assume_role` block sets no `external_id`. As for the gateway's principal, it needs `sts:AssumeRole` on your role and no Amazon Bedrock permission of its own. The Bedrock permissions go on the role being assumed. The gateway must run Claude Code v2.1.281 or later to use `assume_role`.